**I'm on the Pro plan. Am I right that agent view in Claude Code isn't limited to Team and Enterprise, so I should be able to use it too?**

You're right. Anthropic's May 11, 2026 announcement lists agent view on five plans: Pro, Max, Team, Enterprise, and Claude API. On all of them it is offered as a research preview. Agent view is the screen in the Claude Code CLI that shows every session you have in one list, including those running, waiting on you, or done. To open it, press the left arrow from any session or run:

```
claude agents
```